A computer science student writing a Claude Code plugin wants one check to fire only on file edits and another to fire every time. She is puzzled by how the configuration nests.

The examples in the plugin-dev hook-development skill all share one shape. Each hook event holds an array of entries. Each entry has a `matcher`, with values such as "Write", "Write|Edit", "Edit" or "*", and a `hooks` array. The objects in that array have `"type": "command"` or `"type": "prompt"`. The skill's PostToolUse example shows the layers:

```json
{
  "PostToolUse": [
    {
      "matcher": "Edit",
      "hooks": [
        {
          "type": "prompt",
          "prompt": "Analyze edit result for potential issues: syntax errors, security vulnerabilities, breaking changes. Provide feedback."
        }
      ]
    }
  ]
}
```

The skill's Stop example uses "*" as its matcher.